**WACC Reasonableness check**

WACC Reasonableness is a sanity check in Task 3 (Valuation Analysis) of the initiating-coverage skill, which belongs to the equity-research plugin in anthropics/financial-services. It compares the weighted average cost of capital used in the valuation with reference ranges. For typical companies the check asks whether WACC falls in the 8-14% range. Tech and high-growth companies are given a range of 10-14%, and mature or stable companies a range of 7-10%.